**Review comments on a team's Claude Code onboarding notes**

The draft under review:

```
1. Run /agents to build subagents in the interactive editor.
2. Run /advisor opus. We will rely on it long term.
3. Run /add-dir \\server\share to load its files and .claude/ config.
4. Wait for Claude to finish responding before using /add-dir.
5. Run /autofix-pr from any branch. It fixes only lint errors.
```

**Line 1.** This holds only for Claude Code v2.1.197 and earlier, where `/agents` opens an interactive interface for subagent configurations. Later versions print a reminder to ask Claude to create or manage subagents, or to edit `.claude/agents/` or `~/.claude/agents/` directly.

**Line 2.** The syntax is valid. `/advisor [model|off]` enables or disables the advisor tool, which consults a second model for guidance at key moments in a task. It accepts `opus`, `sonnet`, a full model ID, or `fable`, which requires Fable access. Drop "long term", because the advisor is deprecated and turns off starting in January 2027.

**Line 3.** `/add-dir <path>` adds a working directory for file access, but most network paths like this one can't be added, and most `.claude/` configuration isn't discovered from an added directory. Mention that a partial path shows suggestions that `Tab` accepts.

**Line 4.** Waiting is unnecessary. Run mid-response, `/add-dir` lets Claude's next tool call access the directory once you confirm. Add that `DirectoryAdded` hooks run after a successful add.

**Line 5.** `/autofix-pr` detects the open PR of the checked-out branch with `gh pr view`, so check out the right branch first. Its cloud session pushes fixes on CI failures or review comments and by default is told to fix all of them. To narrow it, write `/autofix-pr only fix lint and type errors`. List the prerequisites too: the `gh` CLI and access to cloud sessions.